How does a Ruby developer set the content type or file name explicitly when uploading to the Claude API? The contents are first wrapped in an object that carries those details, and that object replaces the bare contents in the `file:` argument of `anthropic.files.upload`. The Anthropic Ruby SDK's class for this purpose is `Anthropic::FilePart`.

```ruby
anthropic = Anthropic::Client.new
contents = File.read("/path/to/file")

# Replace "..." with the content type to send
part = Anthropic::FilePart.new(contents, filename: "/path/to/file", content_type: "...")
uploaded = anthropic.files.upload(file: part)
puts(uploaded.id)
```